**Triage notes: four tickets from a Claude Opus 5.6 agent platform**

All four agents call the Claude API directly.

**Ticket 1: "The migration task stops mid-turn."** This coding agent's `max_tokens` was well under the 128,000 recommended for agentic coding. The reporter saw little visible output and ruled out the limit. Thinking by Claude Opus 5.6 counts toward `max_tokens` (`maxTokens` in Java and PHP, `MaxTokens` in C# and Go) even when it isn't returned, so the limit is a likely cause.

**Ticket 2: "Some status updates never appear."** The client draws only `text` blocks. Those carry the plan and most brief updates. Claude Opus 5.6 sends updates longer than a sentence or two as progress-update `thinking` blocks, which are empty by default, so this client misses them.

**Ticket 3: "The prompt cache is gone after the test suite finishes."** When the cache expires during long commands or tests, the recommended pattern is the 1-hour cache.

**Ticket 4: "The product-manual assistant opens far too many documents."** With search or document tools, Claude Opus 5.6 can read more than Claude Opus 5.5 on some tasks. This assistant doesn't code, so its system prompt can begin with:

```text
Keep each tool output small. Use narrow search terms and print only the few lines or the one section you need. Widen only if the first look misses. The reader sees only your final answer, not your research, so anything you found and left out is lost to them.
```

In Anthropic's testing, cost on document and research tasks dropped 10–33 percent, while web research and workflow scores slipped slightly. The owner should check quality on the assistant's own tasks. The text isn't recommended for coding, so the agent in Ticket 1 shouldn't get it.